**Enabling Research in Claude**

Research is Claude's feature for in-depth analysis, and it is enabled from the (+) menu in the chat bar. A user who wants a deep look at target roles and companies for a career plan opens that menu and turns Research on. Once enabled, it searches the user's tools and the web and returns a thorough report that cites its sources.